While drawing an architecture diagram for a fantasy-novel plotting app, a developer reaches the box for Claude. Each call carries a chapter draft plus a JSON layout for characters and locations, and he wants to label which parts stay behind after the call.

Sending a raw JSON schema in `output_config.format` is Claude's structured outputs feature, and its zero data retention (ZDR) eligibility is qualified. Prompts and Claude's outputs are not stored. Only the JSON schema is cached, for up to 24 hours since its last use, so the clock counts from the latest request that used it. Restrictions apply to Covered Models.

His app also defines tools with `strict: true`. That setting, strict tool use, runs on the same grammar pipeline as structured outputs, so the same retention terms cover it.